An online furniture retailer runs some customer conversations on Claude Haiku, others on Claude Sonnet, and back-office work on Claude Opus. A developer wrote a returns-handling package, tried it on just one of those models, and asked for approval to use it everywhere.

The package is an Agent Skill, a directory containing `SKILL.md` and any supporting files. Skill effectiveness varies by model, so a good result on one model isn't enough for approval. Enterprises should require testing across the models the organization uses (Haiku, Sonnet, Opus).

In practice, the developer takes the Skill's evaluation suite of 3–5 representative queries and runs it on each of the retailer's three models. The queries include cases that should trigger the Skill, cases that shouldn't, and ambiguous ones. The reviewer then looks at the results for every model before deciding.